**`aws_iam_role` and `aws_iam_role_policy` in the removal plan**

`aws_iam_role` and `aws_iam_role_policy` are the only resource types that should appear in the Terraform plan when you remove Anthropic's access to an Amazon S3 bucket for Enterprise Frontier Safeguards (beta, Claude Platform). Confirm that before typing `yes`, so that your data is kept. The plan comes from the removal command in the Terraform file's header, run in that file's folder with the region and values from setup. Warnings about `-target` are expected, and a later apply creates the roles again.